**The Claude Console wizard ended on a test snippet. Do I need anything from it for my Idira SWA workload, and could I have scripted all this?**

Copy the IDs from that snippet. They go into the environment variables that point the Anthropic SDK at your rule, such as `ANTHROPIC_FEDERATION_RULE_ID` and `ANTHROPIC_SERVICE_ACCOUNT_ID`. For Idira Secure Workload Access (SWA), the wizard starts on the Workload identity page (`platform.claude.com/keys/workload-identity`): click **Connect workload**, select **New provider**, then **Custom OIDC**. It creates the Workload Identity Federation rule and then displays the snippet. Scripting is an option as well, because the Admin API accepts the same federation issuer and federation rule values that you type into the wizard.